**Q: Will users see my CLI's plugin recommendation in cloud sessions or when they drive Claude Code remotely?**

They won't. Claude Code shows the install prompt for a `<claude-code-hint />` tag (the line a CLI writes to stderr to recommend its official-marketplace plugin) only in a local, attended session. Local means the session's workspace isn't on a cloud or remote machine, and attended means the session isn't running unattended.

These examples never prompt:

- a session started with `--cloud`
- a session serving Remote Control
- an agent-team teammate

Beyond being local and attended, the session has to be an interactive terminal session with analytics on, and the plugin must be installable from an official marketplace.